**Q: New line item, nothing on my rate card. What is Claude's proposal-builder skill supposed to put there?**

A blank. The gotchas file for proposal-builder, in Anthropic's Small Business plugin, tells Claude never to invent a rate. With no comparable in your history and nothing in the rate card, it should leave the price empty and ask you:

```
Line 4 — Controls integration: $______

No comparable in your history, nothing in the rate card. Everything else is
priced. Give me a number and it's ready.
```

The file's reasoning is that a blank takes the owner five seconds to fill, while a fabricated number takes ten minutes to notice and might not get noticed. A plausible figure that slips through either loses the job or loses money on it.